**Q: Our fiscal year doesn't match the calendar year and we define several metrics our own way. I assume Coefficient SuperAgent just applies generic definitions and ignores all that?**

That assumption is mistaken, going by its Claude marketplace listing. The listing says Coefficient SuperAgent, a data agent that answers questions about company data, learns four kinds of business context: your systems, your metrics, your business rules and your fiscal calendar. Your data team also has a role in this. It can review that context and certify it, and the stated purpose is that every answer reflects how your business actually operates. A nonstandard fiscal year and in-house metric definitions both fall within what the listing says SuperAgent learns.